**Q: Where should a marketplace slash command record which tools it must have and which are merely nice to have?**

In an HTML comment inside the command's Markdown file. That is the pattern in the marketplace-considerations reference of the command-development skill, which belongs to the plugin-dev plugin in anthropics/claude-plugins-official:

```markdown
<!--
DEPENDENCIES:
  Required:
  - git 2.0+: Version control
  - jq 1.6+: JSON processing

  Optional:
  - gh: GitHub CLI (for PR operations)
  - docker: Container operations (for containerized tests)

  Feature availability depends on installed tools.
-->
```

The comment keeps required tools apart from optional ones. In this example, git 2.0+ for version control and jq 1.6+ for JSON processing are required, while gh (the GitHub CLI, used for PR operations) and docker (used for containerized tests) are optional. The last line notes that the installed tools determine which features are available.